`deleted_credential_count` is a number on the Compliance API activity `ccr_agent_proxy_profile_deleted`. It reports how many credentials were deleted together with a Claude Code agent proxy profile, since deleting a profile also deletes the credentials attached to it. The count is best-effort. When the boolean `deleted_credentials_unknown` is true, the count could not be determined, and a value of 0 does not mean that the profile had no credentials.